In the Product Management plugin, `/synthesize-research` is the command for synthesizing user research. It works from two kinds of material, interview notes and survey data, and turns them into structured insights. Product Management is listed in the Claude marketplace on claude.com, where synthesizing user research is named as one part of the product management workflow it covers.